Sorting and filtering in Claude Sheets, the beta spreadsheet inside Claude (Pro, Max, Ultra, Team, and Enterprise plans), both start with a right-click. For sorting, right-click a cell and open the sort menu; "Custom sort" handles several columns. For filtering, right-click a cell in a table and select "Filter." There you can also type which rows to show, like "overdue" or "top 10 by revenue." A sort or a filter can apply only to you or to all users of the sheet.